**RNA integration in the scvi-tools skill's PeakVI reference**

The PeakVI reference of the scvi-tools skill, in Anthropic's bio-research plugin, is about scATAC-seq analysis, and it gives brief pointers for integrating scRNA-seq. For multiome data, or separate RNA and ATAC measurements from the same cells, it directs readers to MultiVI for joint RNA+ATAC analysis or to the WNN (weighted nearest neighbors) approach. It also notes that labels can be transferred from RNA to ATAC using a shared latent space.